**Why splitting two updates across two `user` messages doesn't help**

A developer has a running result and a follow-up result for the same slow tool call and tries to send both at once by giving each its own `user` message, back to back. The Claude Messages API merges those adjacent messages, so nothing stands between the two results. The fix is to send the first, let Claude respond, and only then send the second. Async tools require exactly this: a response from Claude between two results that share a call.